Halfway through writing an onboarding glossary for a team that builds a board-game rules assistant on the Claude API, a developer gets stuck. Anthropic's documentation names two zero-retention offerings, yet many pages use a bare three-letter abbreviation without saying which one they mean.

Anthropic has a rule for this. The two offerings are legacy zero data retention (Legacy ZDR) and Enterprise Frontier Safeguards zero data retention (EFS ZDR). EFS ZDR is in beta. While it rolls out, any reference to "ZDR" in Anthropic's documentation outside the Enterprise Frontier Safeguards guide means Legacy ZDR.

The glossary entry can therefore read: plain "ZDR" on a feature page refers to Legacy ZDR and should not be read as a statement about EFS ZDR. For details on the beta, the team turns to the Enterprise Frontier Safeguards guide, and the feature eligibility table lists which API features each arrangement covers.